**Our shop assistant on Claude Opus 5.6 has three tools, and sometimes it just replies in words and calls none of them. Did I misconfigure something?**

Probably not, if your Messages API request uses this setting or omits it, since `auto` is the default when tools are provided:

```json
{"type": "auto"}
```

With `tool_choice` at `auto`, a plain reply is one of the permitted outcomes. Suppose the tools are `get_order_info`, `send_email` and `create_invoice`. Claude Opus 5.6 then has four paths: call `get_order_info`, call `send_email`, call `create_invoice`, or respond without calling a tool. It determines which one to take.

Your code should handle both kinds of result by looking for a `tool_use` block, the content block that carries a tool call. The `auto` option works on every Claude model.